# Who reads what an MCP server sends

What a Model Context Protocol (MCP) server returns has two kinds of audience, the model and software. The mcp-builder skill's Node/TypeScript MCP Server Implementation Guide (SDK v2), published in the anthropics/skills GitHub repository, shapes both successful output and failures around that split.

Successful tool output comes in two formats. Markdown is readable text meant for the model. It uses headers and lists, gives dates in human-readable form, shows display names with their IDs in parentheses, and omits verbose metadata. JSON is for programmatic use, so it carries the complete data under consistent field names.

Failures travel through two error channels. A *tool error* is a tool result marked `isError: true`, and the model reads it. A *protocol error* is a JSON-RPC error response that the client application handles, and the model never sees it.

Because a tool error reaches the model, its text should explain how to recover. One of the guide's sample messages is "Rate limit exceeded. Wait a minute before making more requests." With v2 of the MCP TypeScript SDK, a tool handler has two ways to produce such an error. It can return a result with `isError: true`, or it can throw, in which case the thrown error's `message` becomes the text of the result. The message of any error that a tool handler lets escape is therefore text that the model will read.

Resource and prompt callbacks work differently. They have no `isError` channel, so they report a failure by throwing `ProtocolError`, which puts the failure on the channel that the client application handles.